An `anthropic_telemetry_destination` in the Anthropic Terraform provider has a list of the workspaces it covers. If a workspace is added to or removed from that list outside Terraform, the difference shows in the plan, and the apply undoes it. Undoing the change can start or stop that workspace's export. When the list is managed outside Terraform, the resource's configuration should include:

```terraform
lifecycle { ignore_changes = [workspaces] }
```